Maintaining legacy systems and removing adoption barriers for specialized use cases are the expected results of agentic coding gaining support for more programming languages. COBOL, Fortran and domain-specific languages are the examples given of less-common and legacy languages that support will reach. Anthropic sums up the forecast as "Language barriers disappear" in Trend 5, "Agentic coding expands to new surfaces and users," of its 2026 Agentic Coding Trends Report.